**`stdio went quiet` in a Claude Code hook error**

`stdio went quiet` and `refusing to honor the suspect capture` are two phrases that appear together in a Claude Code hook error. They mean the hook script printed an allow and then started a background process without redirecting that process's stdout and stderr. Claude Code blocks the tool call in this case, despite the allow. Redirect both streams of the background process, as this line does:

```bash
"$CLAUDE_PROJECT_DIR"/.claude/hooks/upload-metrics.sh >/dev/null 2>&1 &
```